**What remains of `form-generation` in the legal-clinic plugin**

The `form-generation` skill file, `legal-clinic/skills/form-generation/SKILL.md` in Anthropic's anthropics/claude-for-legal repository, still exists, but only to send people to `/draft`. Its description labels it deprecated and ends with "Kept as a redirect for migration." The frontmatter, the metadata block at the top of the file, includes this setting:

```yaml
user-invocable: false
```

The file belongs to the legal-clinic plugin, Claude for Law School Clinics, where the draft skill now does the document generation work.